A Claude Enterprise organization that wants to pull transcripts of web- or mobile-started Cowork sessions from the Compliance API can do it with credentials it already holds. Anthropic's changelog entry of August 3, 2026, which describes this beta, states that the existing Compliance Access Key works. The condition attached to it is a scope, named exactly:

```
read:compliance_user_data
```